A corporate strategy associate has to find a competitor, see which other businesses are connected to it, and pull its financial figures. He checks whether the Quartr plugin in the Claude marketplace has tools that correspond to those steps. Quartr, which describes itself as financial data and AI infrastructure for company research, lists four company tools and one tool for financial data:

```
search_companies
get_company
list_companies
list_related_companies
get_financials
```

Going by the names, `search_companies` and `get_company` match finding and retrieving a company, `list_companies` matches listing companies, and `list_related_companies` matches his question about connected businesses. The financial data tool, `get_financials`, is the one whose name fits the figures he needs.